To let colleagues adopt AI quickly and try more, one healthcare technology company built internal tools revealing which employees were using AI and for what. Those tools came after adoption had already spread on its own, from individuals to their teammates and neighbors, through hallway and break-room exchanges and weekend projects shown to coworkers. The company was Epic, the maker of MyChart, and Seth Hain, its SVP of R&D, credited the spread to giving every employee the ability to explore AI.